The status label in an infrastructure-planning web app flickers to blank now and then while Claude thinks. The developer reads the raw Messages API stream and copies every `thinking` string into the label.

The app uses thinking titles, the beta status lines enabled on a streamed request with `thinking.display` set to `"titles"` and the header `thinking-display-titles-2026-12-01`. Every title comes as a separate `thinking_delta` within a `content_block_delta` event, with a newline at its end. Some of these events hold an empty string:

```sse
event: content_block_delta
data: {"type":"content_block_delta","index":0,"delta":{"type":"thinking_delta","thinking":""}}

event: content_block_delta
data: {"type":"content_block_delta","index":0,"delta":{"type":"thinking_delta","thinking":"Outlining the bulk copy and change capture step.\n"}}
```

Copying the first event is what clears the label. The handler should skip any event with an empty `thinking` string and display the most recent title.